**Q: Do I need two versions of my `transcode_video` tool, one blocking and one async, for Claude to use?**

One definition is enough. On the Claude Messages API, nothing in a tool's definition marks it as async. Your application decides call by call whether the first `tool_result` carries `status: "running"`, with the outcome sent later. You could answer every `transcode_video` call that way. You could also start the work, give it a few seconds, and send a running result only if it hasn't finished. A clip that completes quickly then gets an ordinary result, which is simpler because a late result usually costs another request and response. Declare the `wait_20261101` tool in `tools` from the first request. Async tools need no beta header of their own.